Reasoning, instruction-following and tone were the criteria that counted most when Notion evaluated models from several providers for its AI features. Co-founder Simon Last said that as Notion wanted to expand to one-click skills, some tasks such as writing and editing were better served by Anthropic's models, and that Notion judged Claude "the best across the board." Anthropic's case study names the model his team found consistently ahead on those three criteria as Claude Opus, without specifying a version.